**Q: Our chat app on Claude Haiku 4.5 raises the thinking budget for hard turns and lowers it for easy ones. I thought only editing the prompt could affect caching, but we're getting cache misses. Are the two related?**

Yes, the varying budget causes them. Under extended thinking, the legacy Claude API mode with `thinking.type: "enabled"`, a change to `budget_tokens` from one request to the next makes cached messages miss. Pick a single budget and send it on every request of a conversation. A fixed value doesn't force the model to spend all of it on easy turns, because the budget is a target and Claude Haiku 4.5 can stop well short of it.